**What to do when CI runners are ephemeral**

Ephemeral CI runners currently can't get a long-lived token that creates Claude Code cloud sessions. Teams testing self-hosted environments, offered in public beta for Team and Enterprise plans, have two ways forward. If the requirement is a machine identity that isn't tied to a person's account, the Anthropic account team is the contact. Otherwise, move the `claude -p` calls off the ephemeral runners and onto a long-lived CI host that has been signed in interactively with `claude auth login`.